Claude Opus 4.6 and Claude Sonnet 4.6 have deprecated status for extended thinking on Amazon Bedrock (bedrock-runtime), Claude Platform on AWS, Claude Models on Google Cloud (Anthropic managed and Google managed) and Microsoft Foundry hosted on Anthropic. The status applies to Messages API requests that set `thinking.type` to `"enabled"` and pass a token budget in `budget_tokens`. Adaptive thinking is the recommended replacement.